The response of `GET /v1/compliance/organizations/{org_uuid}/user_preferences`, a beta Claude Compliance API endpoint, has three top-level fields. `data` is an array of members, each with `conversation_preferences`, `cowork_global_instructions` and a `user` object containing `id` and the current `email_address`. `has_more` is a boolean stating whether a further page exists. `next_page` is the token for the next request and is `null` on the last page.

```json
{
  "data": [
    {
      "conversation_preferences": "Always answer in British English.",
      "cowork_global_instructions": "Prefer short status updates.",
      "user": {
        "id": "user_01WxYzAbCdEfGhJkMnPqRsTu",
        "email_address": "jane.doe@example.com"
      }
    }
  ],
  "has_more": true,
  "next_page": "cGFnZV90b2tlbl9leGFtcGxlXzE3MzQ1Njc4OTA="
}
```